**`tools/registry.py`, `tools/presentation.py` and `serialization.py`**

These three modules belong to the `shopping_agent` package in Anthropic's anthropics/commerce-agents repository, and each describes a different aspect of the shopping agent's tools:

```
tools/registry.py       the tool contracts, in a fixed order
tools/presentation.py   payload schemas for the built-in presentation tools
serialization.py        the payloads read tools return
```

All three sit under `shopping-agent/core`, so the Messages API, Claude Agent SDK and Managed Agents paths share them.